**Questions and answers: Claude computer use failures that resizing won't fix**

The answers summarize Anthropic's May 13, 2026 guide to computer and browser use, written for the Claude 4.6 family (Opus 4.6, Sonnet 4.6, Haiku 4.5) and Claude Opus 4.7.

*Why did the model click a completely different element?*
Anthropic lists three likely reasons. The instruction may be ambiguous, such as "click Submit" when several submit-like buttons exist. Visually similar elements may sit near the target, or the UI may be too complex for one instruction. Prompts with positional context help, for example "click the blue Submit button in the bottom-right of the form". So do smaller steps and more context about the page layout.

*Why does the model seem to fail on a dropdown?*
It may be unable to see the menu. Certain dropdowns may invoke system-level UI that falls outside what the browser viewport captures. In such cases the model should rely on JavaScript execution, keyboard navigation or direct manipulation of the document object model (DOM) rather than clicks.

*Is the keyboard useful elsewhere?*
For very small elements such as system tray icons or tiny checkboxes, keyboard shortcuts or tab-based navigation can be more reliable than clicking. If you control the UI, you can also enlarge targets with a lower system DPI, browser zoom or UI scaling. Anthropic says even a modest increase has a disproportionate impact on reliability.

*What if the task needs more reasoning?*
Anthropic recommends beginning most tasks with Claude Sonnet 4.6, its best balance of clicking accuracy, reasoning and cost. Claude Opus 4.7 is the choice for stronger reasoning, particularly with high-resolution images, and Claude Haiku 4.5 suits cases where latency comes first. Advanced workflows may benefit from an orchestrator + sub-agent pattern, where a reasoning model plans and decides while Sonnet or Haiku carries out the clicks.